**Q: I've been avoiding `claude rm` because I assume it wipes the whole conversation. My list of background sessions is getting long, though. Is it destructive?**

It doesn't erase the conversation. `claude rm <id>` takes a background session off the list, while the transcript remains on your local machine. You can still reach it through `claude --resume`:

```bash
claude rm 7c5dcf5d
claude --resume
```

One exception to expect is that the removal isn't always accepted. Claude Code can refuse to delete a session because of that session's worktree.